A maintainer browsing the `anthropics/claude-quickstarts` repository finds a folder of files that someone else clearly wrote. She wants to know where they came from, whether anyone edited them, and under what terms they are shared.

The folder is `managed-agents/self-hosted-sandboxes/openshell-policy/third_party/openshell/`. It belongs to the openshell-policy reference, which checks the network access of Claude Managed Agents sessions running in NVIDIA OpenShell sandboxes against a signed ceiling. The folder holds four OpenShell protocol definition files. All four were copied unchanged from the `proto` directory of NVIDIA OpenShell at tag `v0.1.2`, found at https://github.com/NVIDIA/OpenShell/tree/v0.1.2/proto. They come under the Apache License 2.0, whose text sits in the `LICENSE` file in the same folder.

To confirm the copies, she can compare them with the files at that tag, and they should match.